Every Monday a municipal parking operator exports meter readings to a CSV, and its developer wants an agent to look for broken meters in that table without the rows being squeezed into a prompt.

Claude Managed Agents can mount the file inside a session, which is one run of an existing agent. With the Python SDK, the CSV is opened in binary mode (`"rb"`) and sent with `client.beta.files.upload`. The returned `file.id` then goes into `resources`, with a `mount_path` that sets where the file is mounted. Mounting happens as part of `client.beta.sessions.create`, so the upload comes first.

```python
with open("data.csv", "rb") as f:
    file = client.beta.files.upload(file=f)

session = client.beta.sessions.create(
    agent={"type": "agent", "id": agent.id, "version": agent.version},
    environment_id=environment.id,
    async_tools={"type": "enabled"},
    resources=[{"type": "file", "file_id": file.id, "mount_path": "/data.csv"}],
)
```

The agent and environment must already exist.